**The `@mcp.prompt()` decorator (Python)**

`@mcp.prompt()` is the decorator that defines a prompt, a pre-built instruction template for clients, in a Python MCP server. It is given a `name` and a `description`, and the function beneath it returns a list of messages that form the complete prompt.

```python
from mcp.server.fastmcp.prompts import base

@mcp.prompt(
    name="format",
    description="Rewrites the contents of the document in Markdown format."
)
def format_document(
    doc_id: str = Field(description="Id of the document to format")
) -> list[base.Message]:
    prompt = f"Reformat document {doc_id} with markdown syntax."
    return [base.UserMessage(prompt)]
```